Scribd, Inc. is a multinational technology company focused on the written and spoken word. Two of its products, Scribd and Slideshare, together hold a massive collection of user-generated content, amounting to hundreds of millions of documents and more. Anthropic's customer case study on the company classifies it under the entertainment industry, gives its size as medium and its location as North America, and lists the Claude Platform as the Anthropic product it uses.